At a freight company, the shared agent has started giving outdated advice about delivery windows, and a lookup into the warehouse system also fails now and then. An operations analyst wants to know whom to contact about each problem.

The ownership table in `CONTRIBUTING-skills.md`, a template in Anthropic's single-agent-loop-kit, separates the two cases. A skill, which the agent loads on demand to cover a subject, belongs to the domain team together with its eval, the test that scores it. One named person on that team is responsible. A tool belongs to the team that owns the API behind it.

So the analyst takes the delivery advice to the named owner of the delivery skill. The failing lookup goes to whichever team runs the warehouse API that the tool calls.